**Q: After I save a change on the Claude for Government Config page, is there a deploy button or something I need to push out to people's apps?**

There is nothing to push. What happens after saving depends on what the setting governs. A setting that governs the admin portal applies immediately. A setting that governs the Claude applications themselves is delivered to each member's application the next time that application refreshes its configuration. Delivery isn't always the moment a member notices the difference, because most changes take effect when the member restarts the application. If a colleague says nothing changed right after you saved, their application may not have refreshed or restarted yet.